**`client.beta().dreams()` in the Anthropic Rust SDK**

`client.beta().dreams()` is the beta accessor for dream resources in the Anthropic Rust SDK (anthropic-sdk-rust). It exposes five methods, and each one takes its own params type. Awaiting `list` yields `Page<BetaDream>`, while awaiting `create`, `retrieve`, `archive` or `cancel` yields a single `BetaDream`. The accessor has neither an `update` nor a `delete` method.

```text
create(DreamCreateParams)      POST /v1/dreams
retrieve(DreamRetrieveParams)  GET  /v1/dreams/{dream_id}
list(DreamListParams)          GET  /v1/dreams
archive(DreamArchiveParams)    POST /v1/dreams/{dream_id}/archive
cancel(DreamCancelParams)      POST /v1/dreams/{dream_id}/cancel
```